**Building an iPhone app here. How does Claude Code work with the iOS simulator, and is it any different between the terminal and the desktop app?**

The two take different approaches. With the Claude Code CLI, Claude drives the iOS simulator through computer use, the capability that lets it control apps on screen, which you enable via `/mcp` on macOS.

The Code tab in Claude Desktop has a dedicated iOS Simulator pane instead. That pane opens automatically, and you can watch Claude run and test your iOS app in it.